A shop that nobody has confirmed as qualified sent in the strongest offer, and the supply chain lead is tempted. She wonders whether it should be in the running at all.

Anthropic's claude-for-manufacturing plugin handles this in its supplier-bid contract through `approval_status`, which takes one of three values: `approved`, `approved_single_source` or `not_confirmed_approved`. The value comes from the candidate list at step 8 of the `supplier-quote-request` skill, and the contract states that it is "Never upgraded by a good bid."

A bid marked `approval_status: not_confirmed_approved` is still shown in that skill's comparison. Any recommendation of it names the requalification the supplier needs first. The lead therefore sees the offer beside the others, and if the skill recommends it, she also reads what has to happen beforehand. The decision itself stays with the buyer, and the skill records it.